Two study nurses disagree over lunch. One thinks only dosing mistakes count as "going off the plan," while the other says that enrolling someone who missed an entry requirement counts too. Their trial's draft protocol came from the clinical-trial-protocol skill in Anthropic's anthropics/healthcare repository, so they check how the skill defines the term.

The term is protocol deviation, and the skill defines it for Section 10.10 as "Any departure from protocol procedures, inclusion/exclusion criteria, or good clinical practice." The definition has three parts. Straying from a procedure the protocol lays out counts. Straying from the criteria that decide who may or may not join counts, which proves the second nurse right. Straying from good clinical practice counts as well. Because the definition says "any departure," small slips qualify too, and the skill then sorts deviations into major and minor.